Trade-off Analysis is the fifth and final step in the system-design skill of Anthropic's Engineering plugin (repository anthropics/knowledge-work-plugins). Its instruction reads: "Every decision has trade-offs. Make them explicit." The step names five factors to consider when doing so, which are complexity, cost, team familiarity, time to market and maintainability. It comes after the Scale and Reliability step.